The Wonda testing console is a Next.js application on Vercel that gave Wondr Health's clinical and coaching teams direct access to test Wonda, the company's Claude-powered AI coach, across six user personas without engineering support. Anthropic's case study of the project identifies the console as what earned the clinical team's trust. The project team put it this way: "Getting them into the tool early, as a partner in evaluation, not a gate at the end, was what built that confidence."